A tech lead at a ticketing company hears two complaints about the forms that his Model Context Protocol (MCP) server shows to users. The labels on choices depend on a property outside standard JSON Schema, and nobody can tick more than one option. He asks whether the protocol ever dealt with this.

It did, in SEP-1330, an MCP proposal created on 2025-08-11. The proposal made two changes to enum schemas, which describe a fixed list of allowed values. It proposed deprecating the non-standard `enumNames` property in favor of patterns that comply with JSON Schema, and it added multi-select enum schemas next to the single-choice ones. The new schemas were validated against the JSON specification.

SEP-1330 is Final and kept as a historical record, so he should confirm exact requirements in the current MCP specification and its changelog.